**Still flickering, but only inside the multiplexer**

A game-tools programmer turned on Claude Code's fullscreen rendering, a research preview meant to eliminate flicker. In a plain terminal tab the display is steady. Inside her tmux 3.6 session it flashes during redraws.

The cause is synchronized output, a terminal capability. At startup Claude Code probes the terminal for it and uses it when the terminal reports support. tmux releases through the 3.6 series don't implement it, so redraws under those versions may flicker more than when Claude Code runs directly in the terminal.

Two remedies apply. She can upgrade to the newest tmux, or she can run Claude Code in its own terminal tab outside tmux and keep tmux for her other work.